Usage metrics, error reports, and surveys are three kinds of Claude Code traffic bound for Anthropic, and an administrator can switch all of them off across every device at once. Separate variables are available for individual categories. For the full opt-out, add an entry to the `env` key in managed settings that gives the value `1` to `CLAUDE_CODE_DISABLE_NONESSENTIAL_TRAFFIC`.